**Q: Same connector name at tenant level and organization level in Claude for Government. Do the settings merge?**

They don't merge. When a connector name appears at more than one level, each member gets only the entry from the most specific level that applies to them, and that entry replaces the others as a whole. Its server address, authentication, products and tool policy are all used, with nothing carried over from the other entries. Suppose the tenant and one organization each define a connector named `search` for an MCP server. A member of that organization with no group-level `search` entry receives the organization's version, and a tool that the tenant's entry switched off isn't inherited as blocked.